A request to add several charts in Better Stack, or to create a dashboard there, is the cue for a particular skill in the Better Stack plugin listed in the Claude marketplace. What gets loaded in those cases is a guide to building Better Stack dashboards, and the plugin lists it under the name `dashboard-builder`.